**Lab: rehearse a migration between the two Google Cloud offerings for Claude**

In this exercise you move a test application from Claude Models on Google Cloud (Anthropic managed) to Claude Models on Google Cloud (Google managed). Work through the five stages in order.

**Stage 1, access.** Confirm that the project and the calling identity meet the Google-managed requirements, including an IAM role with the `aiplatform.endpoints.predict` permission.

**Stage 2, package.** Install the package that supplies the Google-managed client. In Python:

```bash
pip install -U "anthropic[vertex]"
```

**Stage 3, import and client.** In Python, delete `from anthropic import AnthropicGoogleCloud` and the argument-free `client = AnthropicGoogleCloud()`. Put this global-endpoint client in their place, using your own project ID:

```python
from anthropic import AnthropicVertex

project_id = "MY_PROJECT_ID"
region = "global"

client = AnthropicVertex(project_id=project_id, region=region)
```

Other languages make the same swap under different names:

- C# trades `AnthropicGoogleCloudClient` for `AnthropicVertexClient`.
- Go drops `googlecloud.NewClient()` and uses `vertex.WithGoogleAuth()`.
- Java moves from `GoogleCloudBackend` to `VertexBackend`.
- PHP replaces `Anthropic\GoogleCloud\Client` with `Anthropic\Vertex\Client`.
- Ruby changes `Anthropic::GoogleCloudClient` to `Anthropic::VertexClient`.
- Rust goes from `google_cloud::Client` to `vertex::Client`.

**Stage 4, model IDs and features.** Compare the model IDs in your code with the Agent Platform IDs, and confirm that no feature you depend on is unsupported on the Google-managed offering.

**Stage 5, test.** Send a sample request to prove that the setup works, and only then run the application's own code.

For a real migration, add one task before production traffic moves: read about the rate limits, which Google Cloud manages for this offering.